A podcast producer's app already knows when her Zoom interviews start and end. Now she wants it to schedule the calls, listen while they happen, and collect the files afterwards, and she asks where to read next. The "Meeting Details with Event Subscription" guide in the partner-built Zoom plugin for Claude points to three related use cases, one for each wish. Meeting Automation (`meeting-automation.md`) covers creating and managing meetings programmatically, which suits the scheduling. Real-Time Media Streams (`real-time-media-streams.md`) covers access to live audio and video during a meeting. Recording & Transcription (`recording-transcription.md`) covers downloading recordings after a meeting ends. All three files are linked from the same use-cases folder of the plugin in the anthropics/knowledge-work-plugins GitHub repository. Since finished episodes matter most to her, she opens Recording & Transcription first.